**Pocket reference: five snippets for email on self-hosted Claude Managed Agents, each with its catch**

These snippets come up when a self-hosted Claude Managed Agents server is connected to SMTP so that risk detection can send alerts.

**SMTP password in `.env` (Docker Compose)**

```text
CMA_MAIL__PASSWORD='your-password'
```

Catch: the single quotes are required, and a single quote within the password becomes `\'`. A backslash at the end of the password, or right before a single quote, isn't allowed.

**First custom certificate authority (Kubernetes)**

```bash
kubectl -n cma-server create configmap cma-trusted-ca --from-file=ca.pem
```

Catch: this applies only while `server.trustedCA.configMapName` is unset. Follow it by setting that value to `cma-trusted-ca` and restarting the server.

**Restart (Docker Compose)**

```bash
docker compose up -d --force-recreate cma-server
```

Catch: a running check fails. The terminal must have no `ANTHROPIC_`, `CMA_`, `SSL_CERT_` or proxy variables, and the `COMPOSE_FILE` value or `-f` options must match those that started the stack.

**Test email (Docker Compose)**

```bash
docker compose exec cma-server /opt/cma-server/bin/linux_amd64/cma-server check-mail \
  -config /etc/cma-server/config.yaml -to user@example.com
```

Catch: Arm hosts use `linux_arm64` in place of `linux_amd64`.

**Test email (Kubernetes)**

```bash
kubectl -n cma-server exec deployment/cma-server -- /usr/local/bin/cma-server check-mail \
  -config /etc/cma-server/config.yaml -to user@example.com
```

Catch: the binary lives at a different path than on Docker Compose, and names can differ when the values file has `earlierNames: true`. On either platform, replace `user@example.com` with each recipient's address in turn.